A supply-chain student sees a sample agent recommend 700 units of a product that sells about 18 a day, and she wants to reproduce the arithmetic.

The figure follows from the reorder-policy skill in Anthropic's StockPilot workshop (Code with Claude 2026). The target is 30 days of cover plus safety stock, minus what is already on hand:

```
safety_stock = 1.5 × avg_daily_sales × lead_time_days
order_qty    = (avg_daily_sales × 30) + safety_stock − on_hand
```

The result is rounded up to a multiple of the supplier's `min_order_qty`, its minimum order size. In the skill's example, SKU-0057 has `avg_daily_sales = 18.2`, a supplier with `lead_time_days = 7` and `min_order_qty = 50`, and `on_hand = 38`. Safety stock is 1.5 × 18.2 × 7 = 191.1. The order quantity is 546 + 191.1 − 38 = 699.1, which rounds up to the next multiple of 50, giving 700.